**Creating an Agent Skill: the five steps**

Anthropic's article "Building agents with Agent Skills" lays out five steps for creating an Agent Skill, a folder of instructions, scripts and resources built around a SKILL.md file that an agent loads on demand. First, identify a task you repeat. Second, write the SKILL.md file. Third, add the scripts and reference files that the instructions point to. Fourth, install the skill. Fifth, test it on real tasks. The SKILL.md file holds a name, a description of what the skill does and when to use it, and step-by-step instructions.